Both "Check your setup" and the check for a linked workspace are alternatives to the usual way of verifying Enterprise Frontier Safeguards (EFS) on Claude Platform, which is to look for new objects under `slab/` or `safeguards-data/slab/`. "Check your setup" is part of the EFS setup guide, and a platform follows it when another workspace already sends data to the platform's bucket. The linked workspace check covers customers who hold their own bucket.